**Someone mentioned DoorDash has "AI champions." Who are they and what do they do?**

According to co-founder and CTO Andy Fang, speaking in an Office Hours interview with Boris Cherny, DoorDash was identifying champions within each domain, such as sales, marketing, operations and support. They are drawn from people who crop up organically and become prolific with AI tools, including those doing it in their spare time. Fang names the person the champion for their domain and asks them to identify its big pain points, which he said he does not know himself. The champion then either streamlines that workflow using agents or makes coworkers more efficient through a shared set of skills.